A department administrator hopes to save effort by writing one broad statement for everyone. The protein design group needs access, the antibody group does humanisation, a clinician reviews protocols, and an analyst mines the literature. He has the declared use case template from the Binder Gauntlet guide, in Anthropic's anthropics/life-sciences repository, and considers appending a paragraph for each.

The guide says not to. It names antibody humanisation, clinical protocol review and literature mining as unrelated activities that must not be added to the binder design statement to "cover" them. They should be declared as their own use case.

The program reviews an organisation's traffic against the declared use case, its statement of the work being done. He therefore keeps the binder statement limited to computational design and in-silico screening of protein binders, and declares the other work separately.